Two numbers size an uncached Claude conversation, and a cached one takes four. Before deciding to summarize through on-demand compaction (Claude API beta, header `compact-2026-09-04`), add what the last request sent to what Claude replied, since the reply goes into the next request. Those are `input_tokens` and `output_tokens` in `usage`. Prompt caching removes everything up to the last cache breakpoint from the input count, and the way to account for it is to add `cache_read_input_tokens` and `cache_creation_input_tokens`.